A Plugin in a Claude Enterprise organization's marketplace that lacks its own installation setting takes the organization-wide one set for that marketplace, named as `required`, `auto_install`, `available` or `not_available`. Members' personal marketplaces carry no such default and report null. The Plugins API exposes this fallback in List Plugin Marketplaces (`GET /v1/organizations/plugin_marketplaces`) as `default_installation_preference`, passing along any not-yet-named value as stored.